**Handing off an Opus upgrade instead of editing by hand**

A project that still calls the deprecated Claude Opus 4 (`claude-opus-4@20250514`) on Claude Models on Google Cloud (Google managed) has to move to a newer model before Google's retirement date for it. The developer can delegate the code changes to Claude Code by entering the following command, which names the latest Claude Opus model as the destination:

```text
/claude-api migrate this project to the latest Claude Opus model
```